# How to mock an MCP server for `claude plugin eval`

In a Claude Code plugin eval suite, mock files answer MCP tool calls in place of the real server.

1. **Create a directory for the server.** Each server gets `mocks/<server>/`, and each tool gets a `<tool>.md` whose body is the tool result. Use `{{input.<field>}}` to insert a value from the call and `{{file:fixtures/<name>}}` to insert a fixture.

2. **Choose a type per tool.** The default, `type: fixed`, returns the body as written, and `error: true` turns that body into a tool error. With `type: agent`, the judge model follows the body as instructions, acts as the server for the run, and sees earlier calls as history. Only `agent` mocks accept `abort_when`, which is prose naming the sole conditions under which the agent may abort the run. Only `fixed` mocks accept `error`.

3. **Cover several tools with `_server.md` if you like.** This optional file is one `agent` mock for the tools in its `tools:` key:

   ```markdown
   ---
   type: agent
   tools: [list_issues, get_issue]
   ---
   Act as an issue tracker. Keep answers consistent with earlier calls.
   ```

   A `<tool>.md` for the same tool wins over it. Keep `expect:` input guards out of `_server.md`, where they cause a load error unless `tools:` names just one tool. Put them on the individual `<tool>.md`.

4. **Add `_tools.json` for realism.** Save the real server's `tools/list` response under that name in the same directory. The mocked tools then carry their real descriptions and input schemas. Without it they get a permissive placeholder.

5. **Override per case.** A `mocks/` directory inside a case follows the same layout and replaces the suite's mocks one file at a time.